A workspace's Case bucket, which stores Safety Case, Transcript, and response files in Enterprise Frontier Safeguards (beta), should stay in place while that workspace has open Safety Cases. The same holds for its safety data bucket. Before you change or remove either one, respond to each open Safety Case and wait until it closes. Doing the bucket change first means Anthropic might not read your response file, the record of what your team found.